**Code review: skill publishing helper (Anthropic Python SDK)**

The submitted helper creates skills and manages their versions. Here `client` is an SDK client instance.

```python
from anthropic.types import SkillNameTakenError, SkillNameTakenErrorDetails

def create_skill(client, params):
    return client.skills.create(**params)

def add_version(client, skill_id, params):
    return client.skills.versions.create(skill_id, **params)

def get_version(client, skill_id, version):
    return client.skills.versions.retrieve(skill_id, version)
```

**Imports: approved.** The `anthropic.types` module exports specific error types, and each has a companion ending in `ErrorDetails`. `SkillNameTakenError` pairs with `SkillNameTakenErrorDetails`, in the same way that `StorageNotReadyError` pairs with `StorageNotReadyErrorDetails`.

**`create_skill`: approved.** This sends POST /v1/skills and returns a `Skill`. The same resource also provides `retrieve(skill_id)` for GET /v1/skills/{skill_id}, returning a `Skill`; `list(**params)` for GET /v1/skills, returning `SyncPageCursor[Skill]`; and `delete(skill_id)` for DELETE /v1/skills/{skill_id}, returning a `DeletedSkill`.

**`add_version`: approved.** The skill ID leads the argument list, the request is POST /v1/skills/{skill_id}/versions, and the result is a `SkillVersion`. Listing follows the same order: `client.skills.versions.list(skill_id, **params)` sends a GET to that path and returns `SyncPageCursor[SkillVersion]`.

**`get_version`: change required.** The signature is `retrieve(version, *, skill_id)`. The version comes first, and the `*` makes `skill_id` keyword-only, so two positional arguments do not fit. The corrected line is:

```python
return client.skills.versions.retrieve(version, skill_id=skill_id)
```

That call issues GET /v1/skills/{skill_id}/versions/{version} and returns a `SkillVersion`. Any future removal helper needs the same shape, because `delete(version, *, skill_id)` sends DELETE to that path and returns a `DeletedSkillVersion`.